`<a:tbl>` is the element that represents a table in PowerPoint's OOXML markup, as shown in the pitch-deck skill's PowerPoint XML Reference (anthropics/financial-services). It opens with `<a:tblPr firstRow="1" bandRow="1">`, which holds an `<a:tableStyleId>`. An `<a:tblGrid>` comes next, with `<a:gridCol>` entries whose `w` attribute sets column width in EMUs, the length unit used in this markup. Row definitions follow.

```xml
<a:tbl>
  <a:tblPr firstRow="1" bandRow="1">
    <a:tableStyleId>{5C22544A-7EE6-4342-B048-85BDC9FD1C3A}</a:tableStyleId>
  </a:tblPr>
  <a:tblGrid>
    <a:gridCol w="2000000"/>  <!-- Source column - width in EMUs -->
    <a:gridCol w="1200000"/>  <!-- 2024 Size column -->
    <a:gridCol w="1200000"/>  <!-- CAGR column -->
    <a:gridCol w="1200000"/>  <!-- 2030 Projection column -->
  </a:tblGrid>
  <!-- Row definitions follow -->
</a:tbl>
```